Regular export through the Compliance API is how a Claude Enterprise organization preserves scheduled task transcripts that it must keep. A transcript is the sequence of user prompts, assistant responses, and tool calls and results in a session. The export should run on a regular schedule because a user can delete a task at any time, which deletes the sessions its runs started.